**`add_results` and the single user message of the sample loop**

`add_results` expects the last message to contain nothing but tool results, and it rebuilds that message. This suits the sample Python async tool loop for the Claude Messages API, whose only user message is the opening task:

```python
messages: list[MessageParam] = [{"role": "user", "content": "Run the tests of the api package and tell me what failed."}]
```

As written, the loop can't accept a second message from the user. To support one, keep the user's text separate from the results, and have `add_results` build every `user` message.